**Q: I track a software project where every workstream is a pull request. Does the project-artifact plugin need a completely different template for that?**

No. The project-artifact skill, in `plugins/project-artifact` of the anthropics/claude-plugins-official repository, builds a living status page for a project, and its file `swe.md` handles the case where workstreams are PRs. Everything in the skill's `SKILL.md` still applies there. Only one thing truly departs from the base template: the X.Y convention for numbering PRs. The remainder of `swe.md` explains how to pull PR state, supplies an HTML fragment for per-PR write-ups, and lists an optional menu of extras for a heavyweight project.